A Claude Tag Bundle, the named set of access that Claude gets in Slack, can be used through Claude by the members of any channel that has it. For that reason a sensitive Bundle belongs only on private channels. A workspace attachment is broader, since it extends to the workspace's channels, public ones included. This applies to attachments made with the Claude Tag API, which is in beta for Claude Enterprise organizations.